**What an overstated volume leads to**

Overstating annual volume in a quote request may win a lower quote, but the supplier will be unable to sustain that price. Renegotiation follows, badly timed, usually after the alternate source is already qualified and leverage has shifted. This is why Claude for Manufacturing's supplier-quote-request skill, in its bid-comparability reference, forbids inflating the forecast and favours a demand picture that is accurate rather than optimistic.